Span events in Claude for M365 OpenTelemetry traces are timestamped markers of lifecycle transitions, and each span type has its own set:

* `agent.query` (a user turn): `exception`, `file_upload`
* `agent.stream` (a model call): `first_token`, `stream_complete`, `stream_error`
* `agent.tool_execution` (a tool call): `tool_init`, `tool_run`, `tool_result`, `tool_error`
* `agent.compaction` (a conversation summarization): `compaction_start`, `compaction_complete`, `compaction_error`
* `file.upload` (an uploaded file): `exception`

The tool span of a PowerPoint slide worker's call has no `tool_run` event.